**The `citations` list in a Claude API response**

A `citations` list appears on a text block of Claude's answer when citations are enabled and that block uses the document you sent. The API returns the answer split into several text blocks, each with part of the wording, and the blocks that don't draw on the document have no list. In Python:

```python
[
    {"type": "text", "text": "Yes. "},
    {
        "type": "text",
        "text": "You can return an opened blender within 15 days",
        "citations": [
            {
                "type": "char_location",
                "cited_text": "Opened blenders can be returned within 15 days. ",
                "document_index": 0,
                "document_title": "Returns policy",
                "start_char_index": 47,
                "end_char_index": 95,
            }
        ],
    },
    {"type": "text", "text": "."},
]
```